**The `permission_policy` field and what it asks of your application**

`permission_policy` is the field that assigns a permission policy to a custom tool in Claude Managed Agents (beta). It belongs in the tool's own definition, and it is spelled `permissionPolicy` in Java and PHP and `PermissionPolicy` in C# and Go.

```json
"permission_policy": {"type": "always_ask"}
```

A custom tool is one that your application runs itself, so the field depends on your code respecting each call's outcome. Confirm that your application does this before adding the field. If it doesn't, it can run calls that were denied or that still await approval.